A freelance developer has inherited a half-finished program that is supposed to join online video sessions from a Linux server. It fails in several unrelated ways, and she wants one place that sorts the symptoms before she starts guessing.

The Zoom plugin has such a page. It is a partner-built Claude plugin for planning, building and debugging Zoom integrations, kept in the GitHub repository anthropics/knowledge-work-plugins. Among its files is "Common Issues and Solutions", a troubleshooting guide for the Zoom Video SDK on Linux, at `skills/video-sdk/linux/troubleshooting/common-issues.md` inside the plugin. The guide groups problems into session join, audio, video, build and memory issues. It then treats SDK initialization error 7, the required GLib main loop and the rule about which thread may call the SDK, and it includes a table of error codes she can match against her logs.